Claude Tag uses the same Claude in a Slack DM, a public channel and a private channel. The location does not change Claude itself. Three other things do vary from one place to another: who is able to join the work, what Claude can reach, and where Claude keeps what it learns.